**Finding dated prompt text during a Claude API cost review**

A cost review of a Claude API project has to cover the wording of the prompts themselves, since text written for an earlier model can make a newer one over-work. The useful outputs are a report of the dated patterns found and a diff proposing fixes. In the `/claude-api` skill, the `prompt-audit` subcommand delivers both, as one lever among several for reducing input tokens. A project with little prompt text that has had a recent audit may leave this step out.